**Google Drive connector (Claude apps)**

The Google Drive connector lets Claude search the files in your Google Drive and read them. Like the Gmail and Google Calendar connectors, it is an integration between Claude and a Google service, and each of the three covers different material: Gmail covers email, Google Calendar covers calendar information, and Google Drive covers the files you keep in Drive.